Two minutes is the window for checking a test tool call on a Claude Enterprise MCP tunnel, and both log commands look back exactly that far. A Docker Compose host uses this from its deployment directory:

```bash
docker compose logs --since 2m mcp-proxy | grep "request completed"
```

A Helm install named `mcp-tunnel` selects the gateway pods by label:

```bash
kubectl -n mcp-tunnel logs -l app.kubernetes.io/component=gateway \
  -c mcp-proxy --prefix --tail=-1 --since=2m | grep "request completed"
```

Either way, the log being read belongs to `mcp-proxy`.